A data scientist files an issue saying a link inside one of the Claude Cookbooks notebooks is broken. The maintainer who picks it up doesn't want to reply on trust alone and would like the claim checked first.

Step three of the review-issue command, in `.claude/commands/review-issue.md` of anthropics/claude-cookbooks, covers this. When an issue references specific files or notebooks, the command tells Claude to do three things: read the referenced files to understand the context, check whether the issue is valid (for example, whether the broken link actually exists), and look for related issues or pull requests (PRs) that may address it. The step applies only when particular files or notebooks are named. Whether the issue proved valid later appears in the review Claude presents, under Validity Check.